**Q: Path to Anthropic's complete frontend-design skill definition? I cloned `anthropics/claude-code` and can't spot it.**

You have the right GitHub repository. The file sits under the `plugins` directory:

```text
plugins/frontend-design/skills/frontend-design/SKILL.md
```

On the web, the address is https://github.com/anthropics/claude-code/blob/main/plugins/frontend-design/skills/frontend-design/SKILL.md. This is the full skill definition, and it works as a further reference next to Anthropic's sample `<frontend_aesthetics>` snippet, a system prompt passage covering typography, color, motion and backgrounds that encourages models such as Claude Opus 4.5 and Claude Opus 4.6 to build distinctive front ends instead of generic ones. Anthropic also has a detailed blog post on improving frontend design through skills, at https://www.claude.com/blog/improving-frontend-design-through-skills.